**I'm building an agent with a local Python sandbox plus web fetch. Any gotcha in how those two interact?**

There is one, in URL validation. The Claude API's web fetch tool won't open an address that appears only in Claude's own output, but client-side tool results count as a source by default, even when they just echo text Claude produced. Your sandbox returns whatever the code prints. If Claude writes code that prints a URL, that URL now sits in a tool result and becomes fetchable.

Exclude the sandbox with the `url_sources` parameter, assuming it's defined in `tools` as `run_code`:

```json
{
  "type": "web_fetch_20260318",
  "name": "web_fetch",
  "url_sources": {
    "client_tool_results": {
      "type": "except",
      "tools": [{ "type": "tool_reference", "name": "run_code" }]
    }
  }
}
```